**No `text` block before the pause**

Your interface displays the `text` blocks of each Claude API response, and sometimes it has nothing to show at the moment Claude starts waiting on a slow job. This can happen on a model that supports async tools: what Claude writes ahead of the call isn't always delivered to your application as a `text` block. The call in question is the one to the wait tool, named `wait` and declared with type `wait_20261101`.